`role: "system"` is a permitted role for messages placed mid-conversation in the Claude API `messages` list. This holds on supporting models only, and it requires no beta header. Such a message sits partway through the history, since the first message in the list must still have the role `user`. The feature is known as mid-conversation system messages.